**Symlinks and unsearchable directories in glob-like entries**

An ordinary-looking pattern such as `/locked/*.pem` gets a second reading, as the path it spells, when its directory cannot be searched at wrap time, and it is then denied like any path there that cannot be looked at. Denies also treat a symbolic link bearing the entry's name as existing. Allows are stricter. The path must be present as itself, and a symbolic link at any component, counting from the first with `*`, `?`, `[` or `]`, leaves the entry a pattern and nothing more. These rules govern the literal reading of filesystem entries in Anthropic Sandbox Runtime (srt).